**Comparison: what Claude Code does with FileChanged and WorktreeCreate hook output**

Two Claude Code hook events sit outside the usual allow/block decision model, for different reasons. FileChanged runs when a watched file changes on disk. WorktreeCreate runs when Claude Code creates a worktree, an isolated working copy for a session or agent.

| Question | FileChanged | WorktreeCreate |
| :- | :- | :- |
| Can it affect the action? | No, it can't block the file change | Yes, its success or failure decides the outcome |
| What is read? | `watchPaths` and `systemMessage` | The hook's success and the returned path |
| What is discarded? | `continue` | `systemMessage` and `continue` |

The treatment of `systemMessage` differs between them. From a FileChanged hook, it shows up as a short terminal notification in interactive sessions and stays out of the SDK message stream. From a WorktreeCreate hook, it is dropped.

WorktreeCreate has a required result: the path of the directory it created, which becomes the working directory of the isolated session. A hook that fails or yields no path makes worktree creation fail with an error. How the path is delivered depends on the hook type. A command hook (`type: "command"`) prints it as the last non-empty line of stdout and sends everything else to stderr. An HTTP hook (`type: "http"`) puts it in the response body:

```json
{ "hookSpecificOutput": { "hookEventName": "WorktreeCreate", "worktreePath": "/absolute/path" } }
```